Activity inside the Cowork virtual machine gets reported to the security team but is not blocked, because sensors there run in detection mode. Before a sensor is installed, Claude checks the package's signature from the vendor, and it repeats that check at every start of the virtual machine. Admins configure all of this via device management on macOS and Windows, using one of the supported vendors named in the Help Center. This is Cowork's Endpoint Detection and Response (EDR) integration.